**Getting a bell from Claude Code without screen reader mode**

Claude Code rings the terminal bell for attention in screen reader mode, but you can get a similar bell while keeping the regular visual interface. It sounds when Claude is waiting on you. To enable it outside screen reader mode, give the `preferredNotifChannel` setting the value `"terminal_bell"`, written in your settings as `"preferredNotifChannel": "terminal_bell"`.